The slicing software at a 3D-printing shop writes a preview of each job to `preview.png`. A developer wants `claude-opus-5-6` to comment on the preview, but the picture exists only on the workshop machine, with no web address to point at.

For a local file, the Claude API C# SDK offers `Base64ImageSource`, which carries the picture inside the request as base64 text. It has two properties to fill in. `Data` takes the base64 string, produced by reading the file's bytes and converting them. `MediaType` states the image format, which for this file is `MediaType.ImagePng`.

```csharp
string imageData = Convert.ToBase64String(File.ReadAllBytes("preview.png"));

var image = new ImageBlockParam
{
    Source = new Base64ImageSource { Data = imageData, MediaType = MediaType.ImagePng },
};
```

`Convert` comes from `System` and `File` from `System.IO`. The finished `ImageBlockParam` joins the user message's `List<ContentBlockParam>` along with a `TextBlockParam` holding the question.